**Q: I already have several Managed Agents in my workspace. Can I talk to them from Claude Code or Claude Desktop instead of writing a client?**

The Managed Agents: MCP Server (TypeScript) project in Anthropic's claude-quickstarts repository shows how. It is an MCP server that exposes the Claude Managed Agents Sessions API as nine tools. With it, Claude Desktop, Claude Code or claude.ai can drive the agents already in your workspace: list them, start a session, send a message and wait for the reply. Two transports are supported, stdio and Streamable HTTP.